After pasting Claude's values into Microsoft's forms, Liam, the part-time IT contractor for a landscaping company, notices that information has only traveled one way. Microsoft knows about Claude, yet the setup screen on the Claude side is asking for a file.

That file is the Federation Metadata XML. It is the last part of the SAML configuration for Claude single sign-on (SSO) with Microsoft Entra ID, on Team plans, Enterprise plans, and Console organizations with a parent organization. Liam downloads the **Federation Metadata XML** while configuring the Claude application's **Single sign-on → SAML** settings in Entra, then uploads it in the WorkOS setup flow when prompted.

The WorkOS setup flow is part of Claude's Identity and access settings. His client has a Team plan, so it is at claude.ai/admin-settings/identity; Console organizations find it at platform.claude.com/settings/identity.